**Two checks before pairing Claude models as executor and advisor**

First, confirm support. The newer entries are `claude-fable-5-2`, `claude-mythos-5-2`, `claude-fable-5-1`, `claude-mythos-5-1`, `claude-fable-5`, `claude-mythos-5`, `claude-mythos-preview`, `claude-opus-5-6`, `claude-opus-5-5`, `claude-opus-5`, `claude-sonnet-5-6`, `claude-sonnet-5-5`, `claude-sonnet-5` and `claude-haiku-5-5`. The 4.x entries are `claude-haiku-4-5-20251001`, `claude-opus-4-8`, `claude-opus-4-7`, `claude-opus-4-6` and `claude-sonnet-4-6`. Second, confirm the combination, since the working model (executor) and the guiding model (advisor) have to be a valid pair. Both checks apply to the advisor tool, in beta on Claude Platform.